**Q: Total beginner here. I have an Anthropic API key already. Is that all I need before I try the Cookbook notebook that turns audio into interview questions?**

You need two more things. The Claude Cookbook's Deepgram prerecorded-audio notebook (Python, published April 10, 2024) uses Deepgram for transcription, so it requires a Deepgram account with your own personal Deepgram API key. It also needs a URL pointing to an audio file that is hosted on a server. You fill both into variables in the transcription cell:

```python
DG_KEY = "your Deepgram API key"
AUDIO_FILE_URL = "https://static.deepgram.com/examples/nasa-spacewalk-interview.wav"
```

`DG_KEY` holds the Deepgram key, and `AUDIO_FILE_URL` holds the address of the recording to transcribe. The URL shown is the sample file that Deepgram provides. Your Anthropic key is used later, in the step that sends the transcript to Claude.